One thank-you letter per donor is the result a nonprofit development associate gets after giving Claude her donor list. Before the list changes hands, Claude has checked the AI use policy of her own organization and reported what it says; the drafting follows once the list is shared. This letter-writing example is part of "Claude for nonprofits in action: AI policy", a tutorial on Claude Academy.